A startup's technical founder is deciding how to connect her product to AI assistants. Before committing, she wants to know why the standard she is considering is open and where it is heading.

Anthropic gave its reasons in its January 26, 2026 announcement of interactive connectors in Claude. It said it open sourced the Model Context Protocol (MCP) to give the ecosystem a universal way to connect tools to AI. It also said it was extending MCP further, with an extension called MCP Apps, so developers can build interactive UI on top of it, wherever their users are. In practice, MCP Apps lets any MCP server deliver interactive connectors with a rich user interface in any supporting AI product, so her interface would not be limited to Claude.